Sandboxed commands in Claude Code on Linux and WSL can be given a sentinel copy of a credential file, with the real value swapped in by the sandbox proxy on egress. Either the entire file or only the spans that an `extract` regex captures is replaced. The setting for this is `mode: "mask"`, added in version 2.1.221. It doesn't behave the same on macOS, where masking a file falls back to `deny`.